**Q: Claude Fable 5 declined a request, and my backup model never answered. Oddly, the refusal names that backup under `recommended_model`. What happened?**

Your backup was rate limited or overloaded. Server-side fallback (beta, header `server-side-fallback-2026-07-01`) has the Claude API retry a refused request on another model, but in certain cases no fallback runs. You then receive the previous model's refusal, here the one from `claude-fable-5`, and no later entry in `fallbacks` is attempted, even if you listed several. When the cause is a rate limit or overload on the fallback model, `stop_details.recommended_model` holds that model's name. Causes such as an excluded refusal category or a workspace rate limit of 0 on the fallback model set the field to `null` instead.